To know whether something Claude is about to make will need an owner and regular maintenance, the Claude Code team considers its lifespan first. If a team will depend on it, it is a living artifact, and its upkeep is often delegated to Claude as a routine (a scheduled task Claude runs). If no one will look at it a week later, it is ephemeral and can go without such care. The team's test, per Kevin Martin's "How the Claude Code team uses Artifacts," is to ask "How long will this artifact remain relevant?"